A plumbing contractor looks at his ad account and cannot tell which words he should be bidding on, how closely a search should have to match them, or which searches come from people ready to hire.

Keyword work is one of the jobs claimed for Adspirer Search Ads, a paid search plugin on the Claude marketplace for Google Ads and Microsoft Advertising (Bing Ads). According to its listing, Adspirer "handles keyword research and match types, harvests high-intent search terms, prunes the negative keywords draining budget." Match types govern how closely a search must fit a keyword, high-intent terms are searches that signal readiness to act, and negative keywords are terms that block an ad from showing. For the contractor, that means three tasks in one place: choosing keywords, collecting promising search terms and pruning negatives. He sets the strategy and approves the moves.